The parts of a Claude Messages API tool definition each answer a different kind of failure. The `description` is the part to change when Claude calls the wrong tool or more tools than a question needs: say what each tool does and when to use it, and combine tools that overlap. The schema (`input_schema`) and the examples are the parts to change when Claude passes a value of the wrong type or format: give the format in the parameter's own description and add `input_examples`.